Out of habit, a moving company's developer reboots the whole server after any certificate change, just to be sure that the crew-scheduling tools pick it up.

A Claude Enterprise MCP tunnel on Docker Compose offers a direct signal during a certificate authority (CA) replacement. After setup has run and the certificate check prints `OK`, run this from the deployment directory and keep rerunning it:

```bash
docker compose logs --since 1h mcp-proxy
```

The proxy has loaded the new certificate when the log shows `TLS certificate reloaded` with a time later than the setup run. An earlier timestamp doesn't count. If 2 minutes pass without that line, create the proxy and tunnel client containers again instead.

The reload covers only that host. If you added hosts to the install, copy the new certificate to each of them.